**The Two Loops of the 4D Framework for AI Fluency**

Claude Academy's AI Fluency for Builders course teaches a model of human and AI collaboration called the 4D Framework for AI Fluency. The name comes from its four competencies, each beginning with the letter D: Delegation, Description, Discernment, and Diligence. The framework arranges these four in two pairs, which it calls loops, and each loop applies to a different scale of decision.

The inner loop pairs Description with Discernment, and it guides daily AI interactions. Description is the skill of communicating clearly what you need and how you want AI to approach it. A builder practices it when working out how to convey requirements and intent so that they come across clearly. Discernment is the skill of evaluating what AI gives back before acting on it. For a builder, any concern about how to evaluate AI output, or whether to trust it, belongs under Discernment. One competency governs what goes to the AI, and the other governs how the response is judged.

The outer loop pairs Delegation with Diligence. Its scope is wider than a single exchange: it guides the bigger decisions about when and how to use AI.

A quick way to keep the pairs straight is to ask what kind of question is on the table. Wording a request and checking the reply are inner-loop activities, handled through Description and Discernment. Settling when AI should be used, and in what way, is an outer-loop matter, handled through Delegation and Diligence.